# Incident review: a paused thread turn that couldn't be continued

*A fictional review for study. The service calls `claude-opus-5-6` on the Claude API with message threads and Resumable Messages (beta).*

**What happened.** A report-writing turn paused, and the service saved only the resumption token and the message ID. Later it sent the continue request, which was well formed: it pointed at the latest paused response, had empty `messages`, and omitted `system` and `tools`.

```json
{
  "model": "claude-opus-5-6",
  "max_tokens": 32768,
  "messages": [],
  "thread": { "type": "continue", "previous_message_id": "msg_01XFDUDYJgAACzvnptvVoYEL" },
  "resumption": { "type": "enabled", "token": "Er0BCkYIBxgC..." }
}
```

The API returned an `error_code` beginning with `thread_`, and the service had nothing else to send.

**Cause.** A message thread holds a turn's complete blocks on the server, but that storage expires long before the token does. The team had treated the thread as its only copy.

**Actions.**

1. Save the conversation and the complete blocks locally. A turn that ends without any complete block and isn't resumed is recorded as an `assistant` message with empty `content`.
2. On a `thread_` code, follow the thread error table. To resume with the full conversation, either in a new thread or without `thread`, send `system`, `tools`, the earlier turns, the complete blocks, the same token and the same beta headers. A new thread doesn't lift the limit on which fields can change.
3. Should a newer response arrive during recovery, treat it as the turn's next response, and switch to its token if it paused.
4. Send `message-threads-2026-08-12` and `resumption-2026-10-08` on each request of the thread, and handle thread responses that carry no token.